`agents-md` is the public source of the built-in Claude Code mod that loads `AGENTS.md` as project instructions. It includes a `userConfig` option. The code is at https://github.com/anthropics/claude-code/tree/main/mods/agents-md, inside the `mods` directory of the Claude Code repository. Mods are plugins made of JavaScript or TypeScript event handlers, known as hooks, and `agents-md` is published as a complete plugin with its hooks module and tests, so you can read how the loading is implemented.